# Review notes: a Claude Code configuration that raises five warnings

A teammate's new Claude Code setup shows these messages:

```text
~/.claude/CLAUDE.md and ~/.claude/rules no longer load here because CLAUDE_CONFIG_DIR is set
declares type "claudeai-proxy", which only claude.ai connectors use
can’t be read properly until it’s saved as UTF-8
Agent descriptions are over the 15.0k-token limit
Not loaded: rename <path>, then restart — its name uses "<name>", a name reserved for the skills synced from your claude.ai account
```

**Config directory.** Setting `CLAUDE_CONFIG_DIR` stops your home-directory instructions and rules from loading. Please add the line `@~/.claude/CLAUDE.md` to the `CLAUDE.md` inside the `CLAUDE_CONFIG_DIR` directory, and make that directory's `rules` folder a symlink to `~/.claude/rules`.

**MCP entry.** One server in the MCP (Model Context Protocol) config has the type `claudeai-proxy`. That type belongs to claude.ai connectors alone, so delete the entry.

**Encoding.** The file that the third warning refers to needs to be saved again with UTF-8 encoding.

**Agent descriptions.** Claude Code limits agent descriptions to 15.0k tokens, and this setup is over the limit. That is what the fourth line, a configuration warning, reports.

**Reserved name.** The item at `<path>` wasn't loaded, because its name is reserved for skills synced from your claude.ai account. Rename it and restart Claude Code. A related message, `N skill or command names refused`, gives a count of refused names. To see which ones they are, run with `--debug`, then rename them and restart.